Field geologists at a survey firm listen to Claude project transcripts through a read-aloud app while driving. The voice sometimes recites angle brackets and a long passage of instructions that no one recalls typing.

These are XML-style tags inside ordinary `text` blocks. In Compliance API transcripts (Claude Enterprise) from Claude Tag and the new projects experience, they wrap some of the text that Anthropic's servers add to `user` messages. There are two:

* `<system-note>` holds a note for Claude, such as how to handle the message or what changed in the session.
* `<session-context nonce="...">` holds instructions and context for the session, such as a project's instructions and memory.

The app can detect each tag and announce "note" or "session context" before reading the contents. It should not announce an author, since a person can type the same tags, and other added text may be unmarked.